**Decision guide: organization endpoint or workspace endpoint?**

Claude Platform's Rate Limits API has two endpoints for reading limits. Both belong to the Admin API, and keys scoped to a single workspace don't work with them. Each returns entries for rate limit groups, which are sets of limits shared by several models or applied to a resource such as Message Batches.

| You want | Request |
|---|---|
| Every organization-level limit | `/v1/organizations/rate_limits` |
| Organization limits for one model | `/v1/organizations/rate_limits?model=claude-opus-5-6` |
| Only what a workspace has overridden | `/v1/organizations/workspaces/{workspace_id}/rate_limits` |
| Overrides plus inherited values | The workspace path with `include_inherited=true` |

**Starting from a model name.** Choose the organization endpoint, since the workspace endpoint has no `model` parameter. Expect a 404 error when the string fits no group. A model that the organization can access always finds its group.

**Auditing provisioning.** The default workspace response fits, because it contains overrides and nothing else. Read gaps carefully. When `data` lacks a group, the workspace runs on the organization's limits for it, and traffic there is still capped.

**Showing a team its applicable limits.** Use `include_inherited=true`, which adds the values that come from the organization.

**Parsing both.** The organization response wraps entries in `data`, beside a `next_page` field that is `null` in Anthropic's example. Its entries have `"type": "rate_limit"`, an `id` (prefixed `rlt_` in samples), `group`, `models`, and `limits` made of `{type, value}` pairs. Workspace entries have `"type": "workspace_rate_limit"`, so the `type` field tells a shared parser which kind of entry it holds.